Custom UI mode is a mode of the Zoom Meeting SDK for Windows in which the app creates its own meeting window in place of the SDK's default meeting UI. The work is split in two, as the Zoom plugin for Claude describes it. The SDK renders video into the app's window using Direct3D, and the app controls all layout, window management and UI elements.